**Q: I'd like to write an SEP, a proposal for changing the MCP spec. Where does it go, and who gives it a number?**

The workflow runs on pull requests (PRs). Revision 2026-07-28 of the Model Context Protocol (MCP) specification formalized a PR-based SEP workflow through SEP-1850. Under it, an SEP is a markdown file in the `seps/` directory, and its number is derived from the PR. The status of an SEP is managed with labels on that PR. The same process change also formalized the responsibilities of sponsors. In practice, your proposal takes the form of a markdown file under `seps/` submitted in a pull request.